**Can I map a `cart_` ID back to its conversation?**

*Experienced with the Compliance API, but these IDs stump me. I get them from List code artifacts and can't match them to any chat message.*

List code artifacts doesn't give you that link. An ID with the `cart_` prefix belongs to a code artifact, one form that an artifact Claude creates in a claude.ai chat can take. The List code artifacts endpoint returns these, but it does not identify the chat each one came from.

Joining from the message side fails too: code artifacts are not included in the `artifacts` array on messages from Get chat messages. An export for a Claude Enterprise organization that reads only `artifacts` therefore misses them, so call List code artifacts separately to collect them.